# The life of a Claude Code agent proxy profile in the Compliance API

A Claude Code agent proxy profile is a named, reusable bundle of access policy that administrators bind to parts of the organization. The Compliance API activity feed, read with `GET /v1/compliance/activities`, records a profile's creation, binding and deletion as separate activity types.

**Creation.** The `ccr_agent_proxy_profile_created` activity identifies the new profile in three ways. `profile_id` is the identifier, such as "capp_01HX...". `display_name` is the name the profile had when it was created. `slug` is a URL-safe identifier that is unique within the organization. The activity can also include `github_access`, an optional array that describes the GitHub repository access the profile grants. It holds one entry for each GitHub App installation, and each entry names its installation in `github_installation_id`. A profile that grants no GitHub access has an empty array.

**Binding.** Binding a profile to a scope applies its policy to the Claude Code sessions in that scope. The feed records this step as `ccr_agent_proxy_profile_bound`, with `profile_id` for the profile, `scope_id` for the scope's identifier, and `scope_kind` for the kind of scope. `scope_kind` takes one of four values: "organization", "environment", "account", or "agent".

**Deletion.** When a profile is deleted, its policy is removed from everything it was bound to, and the feed records `ccr_agent_proxy_profile_deleted`. The credentials attached to the profile, which hold the secrets the agent proxy injects into requests that sessions send to approved external services, are deleted along with it. Each of those credentials also emits a `ccr_agent_proxy_credential_deleted` activity of its own, up to a limit of 100 such activities for one profile deletion.